**`acceptEdits` permission mode in Claude Code**

`acceptEdits` is one of Claude Code's permission modes, the settings that control how tool calls are approved. In this mode, Claude Code automatically accepts file edits along with common filesystem commands such as `mkdir`, `touch`, `mv`, and `cp`. The automatic acceptance has a location condition: it covers paths in the working directory or in `additionalDirectories`.